A network engineering manager at a regional phone carrier has to brief his director on whether wireless companies are using AI for engineering work as well as for serving customers. He can cite T-Mobile, which Anthropic described as doing both. An article dated Dec 17, 2026 on Anthropic's Claude enterprise announcements page, titled "How T-Mobile uses Claude to reimagine the customer experience", said that T-Mobile was using Claude to improve how it builds technology and delivers better customer experiences. The article marked out the range with two examples: launching new wireless experiences, and tackling complex engineering challenges in minutes. In the briefing, the manager should attribute the phrase "in minutes" to that article and give its date.